**I'm new to Atlassian's AI tooling and reading about the connector for Claude. What purpose does its listing give it, and what does it build on?**

According to the Atlassian listing in the Claude marketplace, the Rovo MCP Server, which is the Atlassian connector for Claude, helps teams "tap into structured enterprise knowledge wherever they work." The listing says it does so while preserving data privacy. As for what it builds on, the listing says the server leverages Atlassian's Teamwork Graph foundation, which it describes as "open, interoperable." These are the listing's own claims. Teamwork Graph also shows up in the connector's tool list, which includes three tools carrying that name.